**Q: I've been handed some enormous PDFs and I'm worried my usual approach of opening the whole thing at once won't hold up. What does Anthropic's pdf skill suggest for big files?**

The performance tips in REFERENCE.md of the pdf skill in anthropics/skills give three pieces of advice for large PDFs. First, use streaming approaches instead of loading the entire PDF into memory. Second, split large files with the command-line tool qpdf and its `--split-pages` option. Third, process pages individually with pypdfium2, a Python binding for Chromium's PDFium library. The same reference shows the qpdf option dividing a PDF into groups of pages:

```bash
qpdf --split-pages=3 input.pdf output_group_%02d.pdf
```